**How a Claude Messages API stream is structured**

A request to the Claude Messages API can include `"stream": true`. The response is then delivered incrementally as server-sent events (SSE), a format in which a server pushes a sequence of events over one HTTP connection. Text, tool use and thinking all arrive as deltas, meaning partial updates to the content being generated.

Every event has two parts. One is an SSE event name, such as `event: message_stop`. The other is JSON data, and that data repeats the event name in its `type` field.

The events come in four stages:

1. `message_start` opens the stream with a `Message` object whose `content` is empty.
2. Content blocks follow, one after another.
3. One or more `message_delta` events report top-level changes to the final `Message` object.
4. `message_stop` closes the stream.

The second stage has an inner structure of its own. A block opens with `content_block_start`, continues with any number of `content_block_delta` events, and closes with `content_block_stop`. Each block carries an `index`, which is the position that the block occupies in the `content` array of the final Message. A block streamed with index 1 is therefore the second element of the finished array.

The third stage includes a `usage` field with token counts. Those counts are cumulative: each one is a running total, and it does not describe only the tokens since the previous event. When a stream contains several `message_delta` events, adding their counts together overstates usage.